A special education director has just lost a staff member midyear and fears that the added paperwork will push the remaining teacher out as well. He looks for accounts from others who faced the same gap.

One appears in Anthropic's case study on MagicSchool, an AI copilot for educators and students that uses Claude. At a conference, a teacher approached founder Adeel Khan and told him that her colleague had quit, leaving her with numerous Individual Education Plans (IEPs) to complete in two weeks. She said MagicSchool's IEP generator prevented her from quitting too. That tool drafts comprehensive plans based on teacher observations.

Khan says this burden is not an uncommon story in public schools, and adds, "When we provide teachers this kind of support, it is life-changing for that teacher, but also for their students." The account is one teacher's experience.